A backend developer at a small logistics company is tired of leaving her editor every time something breaks in production. She writes code in Claude Code, then switches to a browser tab to look at telemetry, then switches back to fix the bug. She wants the checking and the fixing to happen in one place.

The Firetiger plugin, listed in the Claude plugin marketplace, is a Claude Code plugin for Firetiger observability workflows and MCP-powered investigations. It connects Claude Code to Firetiger's MCP-powered platform, and through that connection she can monitor her applications, investigate production issues and query telemetry data without leaving her editor. To begin, she onboards her project by running one command inside Claude Code:

```
/firetiger:setup
```